An IT administrator named Ngozi wants dialogs that Claude Code forwards to remote clients to wait longer for an answer, and she wonders whether she can enter any number of minutes she likes.

The Claude Code setting `dialogExpiry` (v2.1.224 or later) accepts a string from a fixed list: `"60s"`, `"5m"`, `"10m"`, or `"never"`. The last one disables the deadline, and the default is `"5m"`.

```json
{
  "dialogExpiry": "10m"
}
```

Its scope is user or managed settings. A developer can set it in `~/.claude/settings.json`, and Ngozi can set it in the managed settings that her organization deploys. If a session behaves differently from the file, she should check the environment: the variable `CLAUDE_CODE_USER_DIALOG_TIMEOUT_MS` takes precedence over `dialogExpiry` for one session.